**I maintain an MCP server that's instrumented with OpenTelemetry. Will every caller using the Anthropic SDK connect its trace to mine automatically?**

Not every caller. During an MCP tool call, the Anthropic SDK's tool span is the current span, so your server's spans can nest under it in the caller's trace. Two things must hold: the MCP client library has to send trace context in `_meta`, and your server has to read it from there.

Support on the client side varies by library. The Python `mcp` package sends it starting with version 2.0, and so does the C# `ModelContextProtocol` package. The TypeScript, Go, Java, Ruby, and PHP MCP SDKs don't send it on their own, so out of the box those clients give your server no trace context in `_meta` to attach to.